**If I ask the Quora Ads Optimizer plugin why my bids aren't working, won't it just tell me to spend more than my budget allows?**

No, not according to how Automations.app describes the skill. Bid questions belong to `quora-ads-bidding-pacing`, one of the skills in the Quora Ads Optimizer - Automations.app plugin in the Claude marketplace. It diagnoses three things in Quora Ads: bids, targets and pacing. The listing states that it does so while "keeping recommendations within the approved budget." The amount that has already been approved is therefore the limit for what the skill suggests.